# Decision guide: does a request call for the binder-gauntlet skill?

**Are the molecules de novo designed protein binders or miniproteins?** If so, the binder-gauntlet skill in Anthropic's anthropics/life-sciences GitHub repository is in scope, whatever the protein target. It is a validation and developability gauntlet.

**Is structure-predictor confidence the only score so far?** Designs ranked only on ipSAE, ipTM or pAE are the case the skill is meant for, before they are ranked, filtered or finalised.

**What did the user ask?** The skill's description lists these triggers: "validate these binder designs", "run the gauntlet on these", "check developability" and "sequence liabilities". It also applies when a user asks which designs should go to the lab, or asks for controls, a specificity panel or a validation dossier for designed binders.

**Is the campaign still running?** The skill also applies at every selection round. Its reasoning is that a liability found in a final candidate costs a redesign or a caveat, while the same liability found at round one costs nothing. Each selection or refinement round, the shortlist is checked for low-complexity or poly-residue runs, pI and charge patches, A280 measurability, a hydrophobic patch on the free face, designability/sequence recovery, self-association by co-fold, and sequence liabilities, chiefly labile motifs inside the interface. The current top N additionally undergo a monomer refold, the partner-superposition blocker test and an out-of-objective re-prediction with pose agreement. Designs are then kept, dropped, mutated or redesigned.

**What does the session have installed?** The skill is method-only, makes no model calls and needs no network access. Its sequence checks run from a bundled python3 script using the standard library alone. Its structure-based checks depend on the structure predictors and python structure libraries, such as biopython, freesasa and DSSP, that the session has.